A founder of a toy-subscription company asks her engineer a payback question: if they pay a tool to hunt for cheaper settings, what does the hunt cost and what might it return each month?

One measured case uses the Claude API skill's `hillclimb` command. Anthropic's first search on tau2-bench retail, on September 6, 2026, cost $179 USD in evaluation runs plus $228 USD in the search's own tokens. It lowered the agent's token cost from $0.135 to $0.047 USD per task. At 10,000 conversations a month, that is about $1,350 USD before and $470 USD after.

The monthly figure covers the agent's tokens alone, leaving out the benchmark's simulated user and judge. The measurements also ran on earlier models, moving from Claude Opus 5 at default effort to Claude Sonnet 5 at `low`. The engineer should redo the arithmetic with the company's own volume.